**The per-user Claude in Slack app (retired)**

The per-user Claude in Slack app was the earlier way to chat with @Claude in Slack: each person connected their own Claude account. That app is retired. The current product is Claude Tag, which an admin sets up once for a whole team on a Team or Enterprise plan. Where no organization has connected a Slack workspace to Claude Tag, anyone who mentions or messages @Claude there receives a reply saying that the workspace isn't set up for Claude Tag.